**Worked example: reading an `agent.json` for Claude Managed Agents**

This definition combines shapes from the API reference in the launch-your-agent skill.

```json
{
  "name": "...",
  "model": {"id": "claude-opus-5-5", "speed": "fast"},
  "tools": [
    {"type": "agent_toolset_20260401",
     "configs": [{"type": "web_fetch", "name": "web_fetch", "allowed_domains": ["example.com"]}]},
    {"type": "mcp_toolset", "mcp_server_name": "linear"}
  ],
  "mcp_servers": [{"type": "url", "name": "linear", "url": "https://mcp.linear.app/mcp"}],
  "skills": [{"type": "anthropic", "skill_id": "xlsx"},
             {"type": "custom", "skill_id": "skill_abc123", "version": "latest"}],
  "multiagent": {"type": "coordinator", "agents": [{"type": "agent", "id": "agent_..."}]}
}
```

The `model` value is an object so that it can request fast mode, which only Opus 5.5, Opus 5 and Opus 4.8 support. An object like this can also carry `effort` (`low` through `max`) and, on Claude 4.6 and later models, `inference_geo` set to `"us"` or `"global"`.

In `tools`, the `web_fetch` entry is confined to `example.com` and its subdomains. Domains are written as plain hostnames. An entry may use `blocked_domains` in place of `allowed_domains`, and `web_search` accepts the same restriction.

The MCP server appears twice. It is declared by URL in `mcp_servers`, and its tools are exposed by an `mcp_toolset` whose `mcp_server_name` matches. No policy is given here, so those tools fall back to `always_ask`. A tool that the client executes would be added as `{"type": "custom"}` with a `name`, `description` and `input_schema`.

Under `skills`, the first entry is an Anthropic skill, for which `docx`, `pptx` and `pdf` are the other ids. The second is a custom skill at version `"latest"`. The `multiagent` field makes this agent a coordinator of the agents listed by id.